**Name clash: can I rename the platform's tool and keep mine?**

A plugin in our agent registers a custom tool named `wait`, and its prompts mention that name everywhere. I'd rather alias the async-tools one. Claude Messages API.

**Answer:** The rename has to go the other way. The wait tool's `name` is always `wait` and its `type` is always `wait_20261101`, so it can't be aliased. `tools` can't hold both it and a custom tool called `wait`. Keeping only the plugin's version doesn't work either, because a custom `wait` doesn't count as the wait tool, and any request whose `messages` contain a running or late result needs the real entry.

Give the plugin's tool a different name, say `plugin_sleep`, and update its prompts. Async tools run on Claude Opus 4.8 and newer models.